**`$.model.complete` and `$.model.fork` in Claude Code mods**

`$.model.complete` and `$.model.fork` are the two calls a Claude Code mod uses to send its own requests to a model. They belong to the mods API, the `$` object that every hook receives as its first argument. `$.model.complete` sends the mod's prompt on its own. `$.model.fork({ prompt })` sends the current conversation and places the mod's prompt at the end of it. Both are meant for small jobs, such as classifying a piece of text or summarizing it.

```javascript
await $.model.complete({ model: 'haiku', prompt: e.args }) // the prompt alone
await $.model.fork({ prompt })                             // conversation, then the prompt
```